**Q: How fast do supports fade on the below-level math worksheet in k12-lesson-differentiation?**

They fade over the first three problems. Rule R7 in the math reference of Anthropic's k12-lesson-differentiation skill has every worksheet sequence its problems with progressive cognitive demand, and it sets a fade pattern for the below-level one. The counts refer to embedded scaffolds, the organizers, sentence supports or hint text printed on a problem. Problem 1 is labeled Scaffolded and has up to 2. Problem 2 is Guided, with up to 1. Problem 3 and everything after it is Independent, with 0 embedded scaffolds. The exit ticket serves as the Mastery check and may have 0–1.